Oleg's nightly script calls Claude Code non-interactively through Bedrock and has never said how permissions should work. After an upgrade he notices it starting in a different permission mode than before, and he wants the choice to be explicit.

Claude Code 2.1.285, dated September 29, 2026, changed the default here. `claude -p` runs and Python Agent SDK sessions that use a third-party provider, or that have telemetry off, were changed to start in auto mode when no permission mode is configured. This matched how interactive sessions behave.

The change applies only when no mode has been configured, and the `--permission-mode` flag still overrides it. Oleg adds `--permission-mode` with the mode he wants to his `claude -p` command. A teammate running a Python Agent SDK session with telemetry off and no configured mode should expect auto mode as well.